Two friends work at different retailers, ask similar questions about young shoppers in Claude, and get different numbers. One of them, a category buyer, wants to understand why. Both use the Cafeteria connector for Claude, which requires a Cafeteria account and handles sign-in through OAuth. Every query is scoped server-side, meaning the restriction is applied on the server, to the tables that the user's organization is licensed for. Results depend on two things: the data available to that organization and the filters the user chooses, such as age, gender or US state. If the two retailers are licensed for different tables, or the friends filtered differently, their answers can differ. The buyer can start by comparing those two things.